Matching a warm-up to live requests is impossible for one kind of Claude API traffic. The usual advice for a prompt cache pre-warm, which sets `max_tokens: 0` to write the cache without output, is to repeat the live thinking setting because it is rendered into the prompt. Following that advice here ends in an `invalid_request_error`, as the API rejects the setting alongside zero output tokens. Only applications on Claude Mythos Preview or on Claude 4.6 and earlier models can face this, since no other model accepts the setting: extended thinking, `thinking.type: "enabled"`.